**What happens if I type in the email of someone who isn't in our Claude organization yet when sharing a plugin?**

That person is invited to join your organization first, provided your organization lets members send invitations. **Share**, available on Team and Enterprise plans, reaches only members of the organization you're in, which is why the invitation comes before the plugin. Keep this in mind if the address belongs to someone in another organization or on a personal plan: the way to reach that person is to send the plugin file, meaning the `.plugin` file or a zip of the plugin.